Late on a Friday, a developer at an architecture firm tests a new server certificate for Claude's access to the drawing register. Two of three tests succeed, and he's tempted to call that good enough.

It isn't. For an MCP tunnel in Claude Enterprise using your own certificates, a server certificate passes only with all three OpenSSL 3 results:

* **Trust:** the `openssl verify` check against `ca.crt` prints `tls.crt: OK`.
* **Hostnames:** `subjectAltName` shows each route's hostname or the wildcard for the tunnel domain as a `DNS:` entry.
* **Key:** the public keys of `tls.crt` and `tls.key` match, with no passphrase prompt.

When a result is missing, he compares both the certificate authority (CA) certificate and the server certificate with the certificate requirements, then issues a server certificate that passes. The proxy can't detect an untrusted certificate, so a healthy-looking stack wouldn't warn him.